A real-estate listing assistant on Claude Mythos 5.2 keeps getting 400 errors in multi-turn chats. The developer has audited his code: it never edits old messages, and its system prompt and tools are fixed. All traffic, however, goes through a company gateway.

Claude Mythos 5.2 has preserved thinking, so each request that returns thinking blocks gets a prefix check, which fails if `system`, `tools`, or an earlier message changed after a block was produced. Append-only code, meaning code that only adds messages at the end and resends everything else unchanged, needs no changes only when nothing rewrites its requests on the way. A library, proxy, or gateway sits in exactly that position. His next step is to compare what the gateway sends to the Claude API with what his own code sent, and look for differences in `system`, `tools`, messages, and thinking blocks.